**No more hunting for leftover processes**

At the end of each day, Devon runs `ps` on his Linux workstation and kills stray dev servers by hand. He assumes anything Claude Code started in the background needs the same treatment.

Claude Code handles this itself: background tasks, the Bash commands it runs asynchronously, are cleaned up automatically when Claude Code exits. On macOS and Linux the cleanup also reaches processes that detached from the task's shell, such as ones started under `setsid` or `timeout`. Those stop when Claude Code stops the task at exit, and also when Devon stops the task from `/tasks`, the view of running shells and subagents.

On days when he wants a job to continue, exiting is the wrong move. If he backgrounds the session instead of exiting it, his background tasks keep running in the background session.